Getting a first autonomous agent running on Claude Platform follows a short sequence. The developer first creates the agent, next sets up an environment that says where it will run, then starts a session in that environment, and finally streams the responses that come back. These steps line up with the four core concepts of Claude Managed Agents, a beta feature: the agent, the environment, the session, and the events exchanged with the application.